**`${ZOOM_API_KEY}` as an unresolved placeholder**

`${ZOOM_API_KEY}` is a shell placeholder: text that refers to the variable `ZOOM_API_KEY` rather than the key itself. The environment-variable reference of the scribe skill, in the partner-built Zoom plugin from Anthropic's knowledge-work-plugins repository, warns about this form directly: "Do not treat shell placeholders such as `${ZOOM_API_KEY}` as valid configured values." The warning appears right after the two variables required for JWT authentication, `ZOOM_API_KEY` and `ZOOM_API_SECRET`.